**`addAssistantMessageOfContentBlockParams` in Java SDK v3 (Claude API)**

`addAssistantMessageOfContentBlockParams` adds an assistant message from a list of content blocks in v3 of the Java SDK (API version `2026-10-21`). It stands in for two v2 names, `addAssistantMessageOfBlockParams` and the beta `addAssistantMessageOfBetaContentBlockParams`. The user-role method was merged likewise: `addUserMessageOfContentBlockParams` covers what `addUserMessageOfBlockParams` and `addUserMessageOfBetaContentBlockParams` did. You'll find the new names on the builders of `MessageCreateParams`, `StructuredMessageCreateParams`, `MessageCountTokensParams`, and `BatchCreateParams.Request.Params`.